Kofi handles technology setup at a firm with one research desk and one advisory desk. He has added the financial services marketplace from GitHub to Cowork and now sees several plugins listed. He is unsure whether the order matters and whether each person needs all of them.

Order does matter. In Cowork, the financial analysis plugin goes in first, because it is the core plugin and provides the shared tools and data connectors that the other plugins use. After that, a user installs whichever add-ons match their workflow. A research analyst would install financial analysis and then equity research. An advisory banker would install financial analysis and then investment banking. The private equity add-on can wait until someone needs it. Once installed, the plugins activate automatically.